**Interview question: resuming turns under the Resumable Messages beta**

*Prompt given to the candidate.* Your service calls the Claude Messages API with web search, a server tool that the API runs. Some requests enable Resumable Messages, which is in beta and lets one turn span several requests. Explain how you handle `server_timeout` and `pause_turn` on those requests.

*A strong answer covers four points.*

First, `server_timeout` means that the API ended the request at its server timeout or before it. The candidate treats the output as truncated and knows that `content` includes complete blocks only.

Second, the next step depends on `stop_details.resumption`. A `type` of `available` means that the object holds a token, and the token resumes the turn. For every other type, the candidate turns to the Resumable Messages troubleshooting entry "The response has no token".

Third, the value is tied to the feature. A request sent without Resumable Messages never comes back with `server_timeout`.

Fourth, `pause_turn`, which signals that the server-tool loop reached its iteration limit, is also continued by token when the feature is on.

*Follow-up.* "A teammate enabled Resumable Messages on every call but left the old `pause_turn` code, which resends the assistant content and has no token. What can happen?" The expected reply is that a continuation request with the feature enabled and no token can fail with a 400 error, so the code has to pass the paused response's resumption token.

*Weak signals.* The candidate displays a timed-out response as final, or tries to resume without looking at the `type` first.